Plot assignments for a community garden live behind the organizers' own tool server. Their assistant should use that server and the standard agent tools, but it has no reason to browse the internet.

One `tools` array on a Claude Managed Agents agent covers all of this. Sent with cURL to `POST /v1/agents` under the beta header `anthropic-beta: managed-agents-2026-04-01`, this body pairs an `mcp_toolset` entry (the declared MCP server's tools) with `agent_toolset_20260401`, whose `configs` disable both web tools:

```json
{
  "name": "MCP Agent",
  "model": "claude-opus-5-6",
  "mcp_servers": [
    { "type": "url", "name": "my-tools", "url": "https://my-mcp-server.example.com/sse" }
  ],
  "tools": [
    {
      "type": "agent_toolset_20260401",
      "default_config": { "permission_policy": { "type": "auto" } },
      "configs": [
        { "name": "web_fetch", "enabled": false },
        { "name": "web_search", "enabled": false }
      ]
    },
    { "type": "mcp_toolset", "mcp_server_name": "my-tools" }
  ]
}
```

Enable `web_fetch` or `web_search` only when the job needs the web. Under the `auto` permission policy, a tool call can pause for approval. Answer `deny` when nobody is watching the run, and never answer `allow` to every paused call.